**I'm new to running AI rollouts and half my coworkers are wary. I heard Cyera did some sort of livestream for Claude. What was that, and did it help?**

Cyera hosted 18 hours of livestreaming that employees could join whenever they liked. Joe Tustin, the company's Principal Technologist for Applied AI, described the format simply: "we just sat there and worked through problems." Employees worked with Claude live during the stream. Tustin brought it up when discussing the employees who saw Claude as a new tool they didn't trust. By his account, using it live led people to an "aha moment," and his example was someone realizing, "oh wow, I'm now prepped for my next call, and this is a big call."